`routes`, nested at `gateway.config.routes` in the `values.yaml` of Anthropic's MCP tunnel Helm chart (Claude Platform, research preview), maps a name to a URL for every upstream MCP server, meaning a server that the tunnel forwards to. Claude addresses each one as `<name>.<your-tunnel-domain>`, so the entry below is served at `docs.<your-tunnel-domain>`. The server has to be running and reachable from the cluster at the URL given.

```yaml
gateway:
  config:
    routes:
      docs: http://docs-mcp.internal:8080
```